# The Claude Fable 5.1 search nudge, annotated clause by clause

Run at `low` effort, Claude Fable 5.1 is more likely than Claude Fable 5 to skip its search or retrieval tool and reply from memory. One remedy is to raise effort mid-conversation for the turns concerned, which is sometimes the simplest fix and leaves the rest of the conversation unchanged. The other is this system prompt text from Anthropic:

```text
When a query centers on a name you do not confidently recognize, or recognize from a fast-moving area like AI models and developer tools where the landscape shifts within months, the name itself is the thing to verify: search before answering, and include the name as the user wrote it in at least one query alongside any reformulations. This holds even when you have some background on it — partial background is exactly what makes an out-of-date answer sound authoritative, so familiarity is not a reason to skip the search.
```

**"A name you do not confidently recognize."** This is the first trigger, and it covers unfamiliar names.

**"Or recognize from a fast-moving area."** The second trigger catches names the model does know. AI models and developer tools change within months, so recognizing a name says little about its present state.

**"Search before answering."** The order is fixed: the lookup comes first.

**"The name as the user wrote it in at least one query."** Reformulated queries remain welcome, but they accompany the literal spelling and do not replace it. When a user types an odd-looking library name, one query carries exactly those characters.

**"Even when you have some background."** The last sentence closes the loophole of familiarity. A model with partial knowledge can deliver a stale answer in a confident voice, which is why the text refuses background knowledge as grounds for skipping the search.